**Project Glasswing**

Project Glasswing is a limited access program that Anthropic launched in 2026, earlier in the year than its October 6, 2026 article on the work of Comcast and Booz Allen in the program. Its aim is to give defenders of the world's critical infrastructure a head start on securing their codebases. Organizations that take part have put Claude Mythos models to work on the systems they defend.